A bookstore owner's nephew has offered to build a Claude agent that drafts reading-group packets, and he has no idea which object to create first.

Claude Managed Agents is built from four kinds of pieces: agents, sessions, environments and vaults. The minimal end-to-end code path touches three of them and ends by streaming:

```
agent -> environment -> session -> stream
```

He sets up the agent first, then an environment, then starts a session and streams from it. Vaults, which hold credentials such as those for MCP servers, are part of the architecture but are absent from this minimal path. Before writing any of it, he should go through first-run onboarding, which has prerequisites as well as account and region requirements that his setup must meet.